It is Monday morning, and a startup founder has been staring at an empty title slide for twenty minutes. He knows what he wants to argue about expanding into a new country, but he has no outline and no slides to adapt.

Claude for PowerPoint can produce the first version. The add-in is generally available on Pro, Max, Team and Enterprise plans and generates full decks from a plain-language description. He opens a blank deck and states his goal, for instance: "Create a 10-slide deck walking through our market entry hypotheses." Claude builds a draft with a logical structure and professional defaults, which he can then refine. A project lead could do likewise with "Build an internal project update presentation with timeline and next steps." The result is a draft, and the add-in is not meant to replace his own judgment on design and narrative flow.